**Q: How can my code tell that the advisor's guidance was cut off? The result I get back is encrypted.**

Read `stop_reason`. When the advisor model hits the `max_tokens` cap on the Messages API advisor tool (type `advisor_20260301`, beta), the `content` of the `advisor_tool_result` block carries `stop_reason: "max_tokens"`. This holds for both variants, plaintext `advisor_result` and encrypted `advisor_redacted_result`, whichever advisor model you use:

```json
{
  "type": "advisor_tool_result",
  "tool_use_id": "srvtoolu_abc123",
  "content": {
    "type": "advisor_redacted_result",
    "encrypted_content": "EqQBCkYIBRgCIiQ3YTAwMjY1Mi1mZjM5LTQ1NGUtODgxNC1kNjNjNTk1ZWI3Y...",
    "stop_reason": "max_tokens"
  }
}
```

The signal appears only if you set `max_tokens` on the tool definition. Once you detect it, decide whether to raise the cap or let the executor model continue with partial guidance.